An HR development specialist at a university tracks training attendance in a hand-kept spreadsheet and can't tell which offices are falling behind. Meanwhile, staff who attended still get stuck when they try their own tasks.

A training program for Claude Cowork, where users delegate multi-step work to Claude and receive deliverables, can include two elements that fit these problems. Office hours are weekly or biweekly drop-in sessions where users bring real work and get hands-on help from champions, the enthusiastic adopters chosen in each department. LMS integration packages the training into trackable courses in the organization's learning management system, so that completion rates can be monitored across departments and teams needing additional support can be identified.

He schedules a biweekly drop-in staffed by champions and moves the Cowork training into courses. When admissions shows low completion, he knows where to direct extra help.